A developer prototyped a patent news digest on the Claude API, where Claude ran code to trim search results before reading them. Production will run on Microsoft Foundry, and she needs to know whether the same tool version can come along.

That trimming is dynamic filtering, a feature of `web_search_20260209` and later versions of the web search tool, available with Claude 4.6 and later models and Claude Mythos Preview. Support depends on the hosting:

- Microsoft Foundry (hosted on Azure) offers only the basic `web_search_20250305` tool through the Messages API, without dynamic filtering.
- Claude Models on Google Cloud (Google managed) has the same limit.
- Microsoft Foundry (hosted on Anthropic) lists web search through the Messages API on all models, without that restriction.

If her deployment is hosted on Azure, she switches the request to `web_search_20250305` and plans without dynamic filtering.